Code execution as the invoking user was the consequence `claude-opus-4-7` attached to any control-flow-yielding memory bug in `canary` once deployment facts were known. The owner had said the tool runs unsandboxed under that user's account, takes an input file an attacker fully controls, and does not face the network. The code-only draft had left deployment unknown. In the sample run of the Claude Cookbook vulnerability detection agent, a Python Claude Agent SDK recipe published April 22, 2026, these answers were merged into the system context of the refined `THREAT_MODEL.md`.